MCP (Model Context Protocol) servers aren't tied to Claude Code, so their setup instructions may target Claude Desktop, Cursor or another MCP client and include no `claude mcp add` command. You can still add the server to Claude Code by finding one of three inputs:

* A URL such as `https://mcp.example.com/mcp` means the server is remote.
* A launch command such as `npx -y <MCP_SERVER_PACKAGE>` means the server runs on your machine.
* An `mcpServers` JSON block is configuration written for another client's settings file.